**Why can't my Vertex AI service create Claude user profiles? I figured every platform that serves Claude exposes the same endpoints.**

That assumption doesn't hold for user profiles, the records that attribute Claude requests to your end customers. The `/v1/user_profiles` endpoints don't exist on Vertex AI, and they are also absent from Amazon Bedrock and Microsoft Foundry.

Profiles for traffic on any of those three clouds are created in a Claude API organization. For Bedrock and Vertex AI there is a second choice: an organization on Claude Platform on AWS also works. Foundry attribution covers only deployments hosted on Anthropic.

For your service, link the Google Cloud project to the organization holding the profiles before sending any ID. Vertex AI's successful responses don't confirm that an ID matches a profile.